**Q: The Azure half is finished: audience registered, managed identity attached. What's left to create at Anthropic's end?**

Three resources complete Workload Identity Federation for an Azure workload calling the Claude API:

- A **federation issuer**, which registers your tenant's Microsoft Entra issuer with Anthropic.
- A **service account** in your Anthropic organization.
- A **federation rule**, which matches the claims in the Entra token your workload presents.

Whoever does this needs permission to create service accounts, federation issuers and federation rules in the Claude Console for your Anthropic organization, so check for all three permissions first. On the Console's Workload identity page, **Connect workload** followed by the **Microsoft Entra** tile opens a wizard that walks through the issuer, the service account and the rule.